Nine tools make up a Claude Marketplace plugin that brings proprietary primary research to investors. Two of them, `fetch` and `fetch_shared_custom_library`, carry no company prefix. The other seven are `bwg_register_event`, `bwg_cancel_event_registration`, `bwg_my_registered_events`, `bwg_forward_schedule`, `bwg_forward_schedule_changes`, `bwg_search_documents` and `bwg_search_shared_custom_library`. All nine belong to BWG Global Research, a plugin that can be added to Claude from its listing on claude.com.